**Controls for regulated firms in Claude for Financial Advisors?**

Anthropic lists three controls in Claude for Financial Advisors that it says regulated firms need. The first is advisor approval on every action. The second is audit trails. The third is no training on clients' data. The approval control fits the way the product handles follow-ups, compliance checks and updates to the firm's CRM (customer relationship management system): Claude drafts them, and the advisor reviews and approves. These controls are among the topics of Anthropic's on-demand webinar "Inside Claude for Financial Advisors."